**Idle: the paused state of a workflow run**

Idle is one of three states of a workflow run (one execution of an agent-written program that runs many agents) in Claude Managed Agents, which is in beta. The other two are running and ended. An idle run is paused, for example because the session reached its budget. A run that the agent starts after the budget is reached begins idle instead of running. Raising or removing the budget returns it to running, unless an interrupt also paused it.